Once session content is delivered to a worker that you run, Anthropic cannot see how it is handled. Tool outputs and conversation text flow through that worker and remain on your side. Deciding what to keep, what to redact, and what to delete follows your own policies and is carried out by you. For self-hosted sandboxes in Claude Managed Agents, which are in beta, this duty is listed as log retention and session content.